Switching from a redeploy to a database restore won't get around one limit on rolling back self-hosted Claude Managed Agents. If the release that you want to go back to is 0.16.x or older, and the sandboxes live on Google Kubernetes Engine, the cluster's version decides whether you should proceed at all. Go ahead only while that cluster remains on GKE 1.35.